**What replaced `MessageParam\Content` in the Claude PHP SDK?**

*After upgrading, my imports of `MessageParam\Content` don't resolve, and neither does `ContentShape` in my PHPStan annotations. What are they called now?*

Both were renamed in the PHP SDK for Claude API version `2026-10-21`. The class names changed, and the PHPStan types follow the new names:

| Old name | New name |
| --- | --- |
| `MessageParam\Content` | `MessageContentParam` |
| `BetaMessageParam\Content` (beta) | `BetaMessageContentParam` |
| `ContentShape` (PHPStan type) | `MessageContentParamShape` |

Update the imports and the annotations together. The regular message classes are in `Anthropic\Messages`, and the beta ones are in `Anthropic\Beta\Messages`.